A reply that never prints from a self-hosted Claude Managed Agents session can have two causes. An earlier turn may still be running, and its end halts a loop that quits when a turn finishes; the console and `ant beta:sessions connect` both show whether the session is idle yet. Or the message went out before the client was listening, and streams omit whatever preceded their opening. With an `Anthropic()` client in Python, use this order:

```python
message = {"type": "user.message", "content": [{"type": "text", "text": "Report your progress."}]}
with client.beta.sessions.events.stream(session_id) as stream:
    client.beta.sessions.events.send(session_id, events=[message])
```

`client.beta.sessions.events.stream` comes first, and `client.beta.sessions.events.send` follows.